**Q: What does the `supplier-quote-request` skill do? I assumed anything with "quote" in the name was about pricing jobs for our customers.**

This one points the other way. `supplier-quote-request` belongs to the Claude for Manufacturing plugin in Anthropic's `claude-plugins-official` GitHub repository, and it handles the RFQ (request for quote) in the outbound direction. Instead of a customer asking the plant to quote, the plant asks suppliers to quote. The skill builds the package that goes out to suppliers, then carries the sourcing event through response tracking, bid comparison and a recommendation for the buyer. The plugin is described as a reference implementation that is not actively maintained or monitored and is provided AS IS, without warranty.